**Q: Our team already wrote up how we review launches, and I'd hate to retype it all into a setup wizard. Can I just hand it over when I set up the product-legal plugin?**

You can. In Anthropic's claude-for-legal repository, the product-legal plugin's cold-start-interview skill tells Claude to open Part 2, the review-process part, by asking whether you have an existing launch review framework, a risk calibration table or prior launch review memos. You can paste the contents or share a file path. If you upload something, Claude is to read it and extract the categories, the P0/FYI cuts (what blocks a launch versus what is merely noted) and the house format. It then confirms what it found and skips the corresponding detailed questions. If you say "no," it asks the questions one at a time.